`ant profile set` edits config keys on a profile of the Anthropic CLI, a profile being a saved Claude API login with its settings. The keys include `workspace_id`, `base_url` and `organization_id`. It works only on a profile that already exists and never creates one; creation happens through `ant auth login --profile <name>`.

```sh
ant profile set workspace_id wrkspc_01... --profile <name>
```